**Can I limit `ListWorkspaces` to one workspace by giving it that workspace's ARN as the resource? This is for Claude Platform on AWS.**

No. `aws-external-anthropic:ListWorkspaces` is an account-scoped action, and specifying a workspace ARN on an account-scoped action has no effect. Grant it in an Allow statement of its own with a wildcard resource:

```json
{
  "Effect": "Allow",
  "Action": "aws-external-anthropic:ListWorkspaces",
  "Resource": "*"
}
```

Keep workspace ARNs for actions such as `CreateInference`, `CountTokens` and `GetWorkspace`, which can be allowed on a resource like `arn:aws:aws-external-anthropic:*:*:workspace/*`. The similar names are easy to mix up: `GetWorkspace` goes in the workspace statement, while `ListWorkspaces` goes in the `"Resource": "*"` statement.